# Design Note: Following the Client ID Through the Claude LTI Setup

The Claude LTI connects Claude for Education to Canvas LMS as an LTI 1.3 integration. One identifier, the Client ID, appears in every stage of its setup, so it helps to trace where it starts and where it goes.

**Origin.** A Canvas administrator signs in, opens Admin -> Developer Keys, and clicks "+ Developer Key" followed by "+ LTI Key." Once the Claude LTI fields are complete, clicking "Save" causes Canvas to generate a Client ID for that key. Saving is not the final action on the key: the administrator also toggles its state to On.

**First use, inside Canvas.** The app install relies on this identifier. From Admin -> Settings -> Apps, the administrator clicks "View App Configurations," selects "+ App," and sets Configuration Type to "By Client ID." The Client ID from the developer key goes into the form, followed by a click on "Install" and a refresh of the course page.

**Second use, inside Claude.** When a Claude for Education administrator enables Canvas under Organization settings > Connectors, the Client ID is one of the values the settings modal requests.

**Retrieval.** If the Canvas work and the Claude work are done by different people, or on different days, the Client ID can be looked up again in Canvas under Admin -> Developer Keys. It is a separate value from the Deployment ID, which the Claude modal asks for in its own field.